**How long a server job can run in Claude Code**

Whether Claude Code's wall-clock limit and idle timeout can end a long server job depends on whether Claude is waiting for it. When you've configured Claude to wait, those tool call limits last for the job's full duration, though each status check the server answers counts as activity toward the idle timeout. When the job runs in the background, the limits stop applying once the Model Context Protocol server replies with an MCP task, leaving no default Claude Code limit. These rules hold outside cloud sessions and claude.ai chats.